**There's no `.text(...)` in the sample I'm copying from, and I'm lost between two builders. Where do my actual words go when messaging a Claude Managed Agents session in Java?**

They go on the inner builder, through `addTextContent`. Two objects are involved. `BetaManagedAgentsUserMessageEventParams` is the user message event and holds the text. `EventSendParams` is the request, and it takes that event through `addEvent`. Splitting them into variables makes the layering easier to see:

```java
var message = BetaManagedAgentsUserMessageEventParams.builder()
    .addTextContent("Review the auth module")
    .build();

var params = EventSendParams.builder()
    .addEvent(message)
    .build();

client.beta().sessions().events().send(session.id(), params);
```

The send is a beta call in the Anthropic Java SDK. If you want to see the agent's response, open the session's event stream before sending, since earlier events are not delivered to it.